To make code review easier, a game studio's build engineer has CI attach each saved Terraform plan to the job as a download that anyone can open. The engineer also checks the `.tfstate` file into Git as a cheap backup. The configuration uses the Anthropic Terraform provider (`anthropics/anthropic`) to manage the studio's Claude Platform resources.

Both habits should stop. Never commit `.tfstate` files, which hold Terraform's record of managed objects. Treat saved plans as secrets, along with any state or plan artifacts that CI produces. A saved plan is sensitive partly because it records the value of every variable that isn't declared ephemeral.

The engineer should restrict the CI artifacts as tightly as any other secret. In place of Git, state goes in an encrypted, versioned, access-logged, access-controlled remote backend with locking, readable only by the pipeline that applies it.